Should every context window of a long Claude agent task get identical instructions? Anthropic's guidance says no. Tests need to be written and setup scripts created at the outset, and that framework is the job of the first window. Once it exists, each later window is spent iterating on a todo-list. The result is a pair of prompts: a distinct one reserved for the very first context window, and another for the windows that follow it.